An engineer at a marketing software firm needs an assistant that knows a client's whole rulebook, finds relevant background on demand, and remembers what the user said earlier. He is unsure how to divide those jobs.

Brand.ai's design, described in Anthropic's case study on the company, offers one example. Brand.ai built its platform around Claude's context window, the amount of text the model can take in at one time. The case study calls that window industry-leading and says it allows Claude to process entire brand guidelines at once; it does not name a model version. Around Claude, brand.ai implemented two complementary retrieval systems, which are components that fetch relevant material for the model. One surfaces relevant brand insights. The other maintains context in conversations. The case study presents these technical advantages as a reason for choosing Claude that went beyond tone.